To see administrative and resource events from across a whole organization, an integration built on Anthropic's Compliance API queries the Activity Feed. To read actual content, meaning chats, files, projects, project attachments, or local and remote session transcripts, it calls a separate group of endpoints whose results are limited to Claude Enterprise data. Those are known as the content endpoints, and their scope should not be assumed to match the organization-wide reach of the feed.